**60 cases. Add a validation set?**

Probably not. In hill-climbing a Claude-powered app on an eval, a third validation slice is an optional structure for large sets, around 150 cases or more, and for most evals the extra bookkeeping isn't worth it. Its purpose is a final number untouched by round selection: validation is scored every round to pick the winner, and test is held back until the end. The default is a two-way split, where the analyzer (the step that proposes changes) reads train transcripts, while test is scored every round, picks the winning round and provides the headline. Choose the lightest structure that gives a held-out number you can trust.